Roughly five minutes is how long you have, once the command exits, to read what a background shell job in Claude Code printed. After that, both the job's row in agent view and its output disappear automatically, and no copy exists on disk because the capture lives only in memory. This applies to jobs launched by `claude --bg --exec` or by the `!` prefix in agent view, which is in research preview. While the row exists, peek at it with `Space`, attach to it, or run this from your shell:

```bash
claude logs <id>
```